A newsletter writer covering developer tools had one paragraph to fill on what Anthropic launched at its London conference, and needed the release stage of each item right.

At Code w/ Claude London 2026, Anthropic announced two new capabilities for Claude Managed Agents, both available on the Claude Platform. The first was self-hosted sandboxes, released in public beta, which let an agent operate in a sandbox that the customer controls. The second was MCP tunnels, released as a research preview, which connect agents to a customer's private Model Context Protocol (MCP) servers.

The stages differ, so the writer should keep them apart: public beta for the sandboxes, research preview for the tunnels. Anthropic described both in its recap of the event, dated May 26, 2026.